After migrating from the Claude Agent SDK to Claude Managed Agents (beta), your custom tool code stays where it was, in the process you run, but nothing invokes it for you anymore. The SDK used to dispatch such functions automatically. Now your client has three jobs for each call: notice the request in the session's events, execute the function, and send the output back. The request arrives as `agent.custom_tool_use`, and the reply goes out as `user.custom_tool_result`.